An engineer at a machine-parts distributor wants to predict how far a quoting agent on `claude-haiku-5-5` will get on a fixed token allowance. Every step looks up a bearing or gasket in the catalogue, and the engineer needs a rule for what each step costs.

Task budgets, in beta behind the header `task-budgets-2026-03-13`, show Claude a countdown across an agentic loop, meaning everything it does in response to one user message that carries no tool results. On each request the countdown falls by two things only. The first is what Claude generates: thinking, tool calls and text. The second is content it has not seen before, such as the newest catalogue result. History that the client resends adds nothing.

```python
output_config = {"task_budget": {"type": "tokens", "total": 100000}}
```

With this Python setting, a step with a 2,800-token result and 4,000 generated tokens costs 6,800. The countdown is visible only to the model.